**Our developers' code already has to pass SonarQube. Am I right that the SonarQube plugin holds Claude's code to the same bar?**

Yes, that is SonarSource's claim for its SonarQube plugin in the Claude plugin marketplace. SonarSource says the plugin takes the same quality standards that already govern developer-written code and applies them to every line of code Claude produces. It names four things that come with those standards: 7,500+ rules, secrets scanning, agentic analysis and quality gates, across 40+ languages. One condition applies to the agentic analysis part. Agentic Analysis requires SonarQube Cloud, with those features enabled in your organization's admin settings, so a team should confirm that setup before counting on it.